**Q: Am I right that the name and description at the top of SKILL.md decide when Claude uses my skill?**

Yes. The skill-creator guide in Anthropic's plugin-dev plugin states that the `name` and `description` in the YAML frontmatter of `SKILL.md`, a skill's required file, determine when Claude will use the skill. It advises being specific about what the skill does and when to use it, and writing in the third person: "This skill should be used when..." instead of "Use this skill when...".

The guide's own frontmatter follows that advice:

```
---
name: skill-creator
description: Guide for creating effective skills. This skill should be used when users want to create a new skill (or update an existing skill) that extends Claude's capabilities with specialized knowledge, workflows, or tool integrations.
license: Complete terms in LICENSE.txt
---
```